Cache reads in Claude Platform's prompt caching fall into three price levels, each expressed against the model's base input price:

- 2.5%: Claude Fable 5.2, Claude Mythos 5.2, Claude Fable 5.1, Claude Mythos 5.1
- 5%: Claude Opus 5.6, Claude Opus 5.5, Claude Sonnet 5.6, Claude Sonnet 5.5
- 10%: other models

No single percentage covers the whole lineup, so the model has to be known before a cache read can be priced.